The decision has been made at an agricultural software company: Claude Code sessions will run on the company's own machines. Dele, the IT administrator, has been given the job and needs to know where to begin.

The feature he needs is called self-hosted environments, which Anthropic put into public beta on Aug 6, 2026. It runs Claude Code sessions on infrastructure the organization owns, inside its network, rather than on Anthropic's infrastructure. To set these environments up, Dele opens Manage self-hosted environments in admin settings. This step matters because the feature was off by default when announced. Before starting, he should check that the company qualifies: the beta was offered on Team and Enterprise plans, and at announcement it was not available to organizations using zero data retention.